The address `console.anthropic.com` has forwarded visitors to `platform.claude.com` since January 12, 2026. On that date the Claude Console moved to its new home as part of Anthropic's Claude brand consolidation. The redirect was automatic, so bookmarks and links that used the earlier address continued to work.